An engineering manager at a logistics company has a team halfway through building a tool that summarizes shipment notes. His director asks whether the work should pause, in case the model they call from their code is about to cost more than it did when the project began.

The team uses Claude Sonnet 5, so the manager can point to Anthropic's changelog entry of August 10, 2026. That entry lists its account type as API, meaning accounts that reach the model programmatically, as his team does. It told developers: "You can keep building on it at the price you have today."

The reason is that the introductory pricing of Claude Sonnet 5 became its standard price. Anthropic said the model would stay at $2 per million input tokens and $10 per million output tokens, so that announcement gave the manager no price increase to plan around.